Member emails at a gym chain are already being sorted by a working Claude function, and the developer has blocked out a week to build a separate test harness from scratch.

Most of that harness exists already. Anthropic's ticket routing example for the Claude API turns the deployed Python SDK classifier into an evaluation function with two changes. First, the function accepts `actual_intent`, the known category from a test case, and compares it with the intent that `claude-haiku-5-5` predicted. Second, it returns `message.usage`, the call's token usage, so cost can be calculated from input and output tokens. A declined request is scored as wrong and still returns its usage.

```python
def classify_support_request(ticket_contents, actual_intent):
    # ...build the prompt and call client.messages.create(...) as before
    usage = message.usage
    if message.stop_reason == "refusal":
        return "", "", False, usage
    # ...extract summary and intent as before
    correct = actual_intent.strip() == intent.strip()
    return summary, intent, correct, usage
```